**Q: If I send both my own system prompt and `tools` to the Claude API, does one replace the other?**

Neither is dropped. When a request includes `tools`, the Claude API constructs a special system prompt out of three inputs: your tool definitions, the tool configuration, and any system prompt you specified. The result is designed to instruct the model to use the tools and to supply the context they need to operate properly.

The constructed prompt ends in this order:

```text
Here are the functions available in JSONSchema format:
{{ TOOL DEFINITIONS IN JSON SCHEMA }}
{{ USER SYSTEM PROMPT }}
{{ TOOL CONFIGURATION }}
```

Your text therefore sits after the JSON Schema tool definitions and ahead of the tool configuration.